Left unset, `max_retries` equals 2 in the Anthropic Ruby SDK, so a Claude API request that keeps failing with a retryable error is attempted up to three times in all. Pass the option to the client constructor to change it for every request, or put it in `request_options` to change it for one call.

```ruby
anthropic = Anthropic::Client.new(max_retries: 0) # retries off

anthropic.messages.create(
  max_tokens: 1024,
  messages: [{role: "user", content: "Hello, Claude"}],
  model: :"claude-opus-5-6",
  request_options: {max_retries: 5} # this call only
)
```